Adam Hnaien is a self-taught engineering student who co-built ARIA (Adaptive Runtime Intelligence), a factory-maintenance project that won the Best Use of Claude Managed Agents prize at the Built with Opus 4.7 hackathon. His plan after the event, as reported in Anthropic's June 15, 2026 article on the winners, was to continue exploring opportunities in industrial agentic AI. He also planned to use the API credits to continue building and experimenting.